**`BetaBrowserNavigateResult` and its unparsed URL**

`BetaBrowserNavigateResult` is the return type of `navigate` in a custom driver for the browser toolset (beta, Anthropic Python and TypeScript SDKs). Claude reads it in this form:

```
Navigated to {url} — {title} (HTTP {status})
```

The SDK doesn't parse the URL your driver returns. A username or password inside it reaches Claude, and so does the path of a `file:` URL or the contents of a `data:` URL.